**What protects the Google sign-in flow in Claude Desktop on 3P**

Two mechanisms secure in-app Google sign-in when Claude Desktop on 3P connects to Google Cloud's Agent Platform (formerly Vertex AI): PKCE and a redirect to the device's loopback address. For installed applications, Google does not treat an OAuth client's secret as confidential. An administrator who wonders which credential can safely be shipped to devices inside a managed configuration profile can therefore include the Client secret of the **Desktop app** OAuth client created for this flow.